Giving a Python SDK script the credential from an `ant` CLI login means placing `ANTHROPIC_AUTH_TOKEN` in the script's environment, where the Claude API SDK reads it.

```sh
set -a; eval "$(ant auth print-credentials --env)"; set +a
python my_script.py
```

Wrapping the `eval` in `set -a` and `set +a` matters because the evaluated text contains plain assignments lacking `export`. Those assignments, which include `ANTHROPIC_BASE_URL` for profiles that define one, are the output of the `--env` flag.